**Staying on `web_search_20250305` for now. Which settings am I giving up?**

*We use the basic version of Claude's web search tool on the Messages API and aren't ready to move.*

Of the tool's optional parameters, you give up only `response_inclusion`, which controls how search result blocks appear in the response. It requires `web_search_20260318` or later.

Alongside `type` and `"name": "web_search"`, the basic version accepts:

- `max_uses`, a cap on the number of searches in a turn
- `allowed_domains` or `blocked_domains` for domain control, but never both in one request
- `user_location`, which localizes results
- `allowed_callers`, accepted by every version, which controls whether Claude calls search directly or from code execution

Separately from parameters, dynamic filtering, where Claude runs code to filter results before they reach the context window, arrives with `web_search_20260209`.